**Why a Cowork shell command may not run in Auto mode**

Two outcomes keep a shell command from running in a Cowork task that uses Auto mode on a third-party (3P) deployment: being blocked, and being impossible to check. Each command also typically costs an additional provider request before it proceeds. Both effects date from 2026-11-10, when Claude Desktop v5.1231.0 made such tasks hold every shell command until Auto mode's check finished.